**Q: I've built backends for years and assumed the WeWeb plugin for Claude has a single generic tool for making backend workflows. Is that how it's set up?**

No, the WeWeb plugin lists four separate tools for creating backend workflows. On its Claude marketplace listing they are `createApiBackendWorkflow`, `createEventTriggerBackendWorkflow`, `createInternalBackendWorkflow` and `createMiddlewareBackendWorkflow`. Each name follows the same pattern: `create`, then the kind of workflow (API, event trigger, internal or middleware), then `BackendWorkflow`. The plugin is for building WeWeb projects using Claude, and these four sit in the same tool list as workflow tools without "Backend" in their names, such as `createPageWorkflow` and `createAppWorkflow`.